Carlos used to run a vulnerability scan on his team's booking API by hand before each release, with nothing scheduled. Now the project shows its old findings, but new commits aren't being reviewed.

His project was moved when the earlier version of Claude Security, in beta for Claude Enterprise plans, was retired on November 23, 2026. A moved project that had no active scan schedule arrived paused. The project's owner, or anyone with the Full role on it, can click "Resume scans," provided they have access to the repository. Full is one of the three sharing roles, alongside Triage and View.

Resuming does more than start a single scan. It turns on continuous monitoring, in which Claude reviews all the code in the project and keeps reviewing it, charged at token cost. Carlos should expect that ongoing charge before he clicks.